Mei runs a small trivia app whose players ask about geography, arithmetic and astronomy. She has sketched three separate lookup services and would rather maintain one.

A single Wolfram Alpha tool for Claude can span all three subjects. The Claude Cookbook recipe "Using the Wolfram Alpha LLM API as a tool with Claude" (April 3, 2024; Anthropic Python SDK, model set to `claude-haiku-5-5`) defines one tool named `wolfram_alpha` and describes it as useful for mathematical calculations, scientific data and general knowledge questions.

Its example usage runs that tool on one question of each kind:

- General knowledge: the 5 largest countries by population.
- Mathematics: the square root of 1764.
- Scientific data: the distance between Earth and Mars.

To follow the recipe, Mei needs a Wolfram Alpha App ID, which she can create for free and store in `WOLFRAM_APP_ID`.